The `claude-api` skill, an open-source Agent Skill that gives Claude reference material for the Claude API, detects a project's programming language automatically. It examines project files for evidence: `requirements.txt` points to Python, `tsconfig.json` to TypeScript, and `go.mod` to Go, among other examples. The skill then loads the documentation that matches the detected language. When a project uses multiple languages, Claude asks the developer which one applies.